A university's central IT office keeps each faculty in its own Zoom sub account. Elena, an engineer there, is designing a tool to list and clean up lecture recordings across faculties, and a dean has asked whether it can pull transcripts too.

Elena's starting point is `recording:master`, which views and manages sub accounts' user recordings. It is one of Zoom's classic OAuth scopes, the named permissions that apps hold, as listed in `classic-scopes.md` in the Zoom plugin of Anthropic's `knowledge-work-plugins` repository. Its APIs include List all recordings, List an account's recordings, List archived files and Get meeting recordings. Others delete and recover recordings, get and update meeting recording settings, and handle recording registrants and registration questions.

The dean's request is the gap. Get a meeting transcript is not listed under `recording:master`, though it appears under `recording:read`, `recording:read:admin`, `recording:write` and `recording:write:admin`.